`ZoomMtg.init()` initializes Client View, the full-page view of the Zoom Meeting SDK for Web. In the example from the Zoom plugin in Anthropic's knowledge-work-plugins repository it receives a `leaveUrl`, a `success` callback, an `error` callback and `disableCORP: !window.crossOriginIsolated`. The negation makes `disableCORP` true when the page lacks the COOP/COEP headers, meaning `Cross-Origin-Opener-Policy` and `Cross-Origin-Embedder-Policy`.

```javascript
ZoomMtg.init({
  leaveUrl: '/meeting-ended',
  disableCORP: !window.crossOriginIsolated, // Disable if no COOP/COEP
  success: () => {
    // ZoomMtg.join() is called here
  },
  error: (err) => console.error('Init error:', err)
});
```